**What counts as crossing the line in Anthropic's claude-for-financial-advisors project?**

Five kinds of behavior are named as unacceptable in the Code of Conduct of the GitHub repository anthropics/claude-for-financial-advisors. The first is harassment, intimidation, or discrimination in any form. The second covers trolling, insulting or derogatory comments, and personal or political attacks. Harassment appears again as a third item, which states that both public and private harassment are unacceptable. The fourth is publishing another person's private information without explicit permission. A final catch-all item reads "Other conduct that could reasonably be considered inappropriate in a professional setting," so behavior can violate the Code without matching one of the first four descriptions.